Prefix reuse is the rule that lets a fork read its parent's prompt cache on the Claude API. A fork is a separate call made for a side task such as summarization, compaction or a sub-agent. It takes `system`, `tools` and `model` verbatim from the parent request and adds its own content last. If any of the three is rebuilt with a difference, the fork misses the parent's cache entirely. In Python, with requests held as dictionaries:

```python
fork = {
    "model": parent["model"],
    "tools": parent["tools"],
    "system": parent["system"],
    "messages": parent["messages"] + [
        {"role": "user", "content": "Summarize the decisions made so far."}
    ],
}
```